**Emergency-related user lists on the Zoom Phone Dashboard**

Two Zoom Phone Dashboard endpoints return lists of users tied to emergency features, and each has its own granular OAuth scope. Users with a default emergency address are listed under `phone:read:default_emergency_address`, and nomadic emergency services users under `phone:read:nomadic_emergency_services`. Either scope is completed with `:admin` or `:master`. The partner-built Zoom plugin in anthropics/knowledge-work-plugins gives these entries in its OAuth reference file, `granular-scopes.md`.